**From an empty folder to Claude's answer: a Rust session, narrated**

A Rust developer wants Claude to suggest names for a hiking club. Three shell commands prepare the project. The first creates it, the second adds Anthropic's SDK crate, and the third adds the Tokio async runtime with its `macros` and `rt-multi-thread` features:

```bash
cargo new claude-quickstart && cd claude-quickstart
cargo add anthropic
cargo add tokio --features macros,rt-multi-thread
```

She then overwrites `src/main.rs`:

```rust
use anthropic::{
    Client,
    types::messages::{MessageCreateParams, MessageParam, Model},
};

#[tokio::main]
async fn main() -> anthropic::Result<()> {
    let client = Client::from_env()?;

    let question = MessageParam::user("Suggest five names for a hiking club.");
    let params = MessageCreateParams::builder()
        .model(Model::ClaudeOpus5_6)
        .max_tokens(1000)
        .messages([question])
        .build();
    let message = client.messages().create(params).await?;

    println!("{}", message.text());
    Ok(())
}
```

Tokio is on the dependency list because the SDK's Messages call is asynchronous. `client.messages().create(params)` has to be awaited, so `main` is declared `async` and carries the `#[tokio::main]` attribute. The call can also fail, which explains the `?` after `.await`, the `anthropic::Result<()>` return type and the final `Ok(())`.

Printing takes a single statement. The response value in the Rust SDK has a `text()` method, and `println!("{}", message.text());` writes Claude's answer to the terminal. A developer arriving from the Java, PHP or Ruby quickstarts would expect a loop here, since those programs walk the response's content blocks and print only the ones that hold text.

With `ANTHROPIC_API_KEY` exported, or with a sign-in from `ant auth login`, she starts the program with `cargo run`. The request goes to the `claude-opus-5-6` model, which `Model::ClaudeOpus5_6` selects.